To let a reader see an answer first and the retrieved articles underneath, the Claude Cookbook's RAG tutorial for Claude and MongoDB (published March 6, 2024) uses one call and two print statements in Python. The call produces the answer from `claude-opus-5-5` and the string of articles found by vector search. A print labeled "Response:" then outputs the answer, and another labeled "Source Information:" outputs the articles. The values being printed are `response` and `source_information`, unpacked from `handle_user_query(query, collection)`.

```python
query = "Give me the best tech stock to invest in and tell me why"
response, source_information = handle_user_query(query, collection)
print(f"Response: {response}")
print(f"\\nSource Information: \\n{source_information}")
```